**Skipping votes that carry no information**

Verifier votes that cannot tell you anything only add waiting time. Once `inflight >= confirm_needed + refute_needed - 1` is true, any further votes are uninformative whichever way they fall, so starting them adds latency and nothing else. Avoiding that delay, rather than saving money, is the stated motive for stopping at this point. The rule is known as the pigeonhole exit, and math-olympiad, Anthropic's adversarially verified competition-math plugin, applies it on Haiku, Sonnet and Opus alike.